**Creating quotes, orders and deal registrations through Zoom Commerce**

Submitting a subscription quote for provisioning is one of eleven write operations in the Zoom Commerce API. The others include creating and updating quotes, creating subscription orders, previewing delta metrics for orders and quotes, creating and updating deal registrations, attaching a PDF to a deal registration or quote, creating end customer accounts and adding contacts. In the Zoom plugin's classic OAuth scopes reference (repository `anthropics/knowledge-work-plugins`), the account admin scope behind these operations is `zoom_commerce:write:admin`.